**Q: Why does the commercial-legal setup push so hard for specific answers? And am I stuck with whatever I say?**

Every command in Anthropic's commercial-legal plugin reads from the plain-text configuration that the cold-start interview writes. The skill explains that a generic configuration gives generic output: default playbook positions, a default escalation matrix, a default house style, and a review that feels written for someone else's contracts team. Specific answers, such as your real LoL (limitation of liability) cap, your real escalation thresholds and your real one-thing deal-breaker, make the outputs fit how your team works.

You are not stuck with your first answers. The interview's orientation says: "Everything you answer can be changed later."